Staff at a regional brewery can ask a chat bot which build of the inventory plugin was uploaded most recently. The bot's developer currently pulls the plugin's whole version history and discards everything except the top entry.

The Plugins API, available to Claude Enterprise organizations only, answers this in one lookup. `GET /v1/organizations/plugins/{plugin_id}/versions/{version}` returns a single plugin version, an immutable snapshot of the plugin's files from one upload. It needs an Enterprise Admin API key with the `read:plugins` scope.

`{version}` is either a version ID or the literal `latest`:

```
GET /v1/organizations/plugins/plugin_01Hq3vX8kZcN2mB7pR4tY9wL/versions/latest
```

`latest` resolves to whichever version the plugin's `latest_version_id` identifies at the time of the request. That version is not always the one members receive, because a pinned plugin stores new uploads without serving them. Any other value without the `pluginver_` prefix returns `400`.